**A narrow agent for a bike-share operator**

Each night, a bike-share company needs an agent to read dock counts, list the stations that are short, and draft a route for the rebalancing vans. The task has clear inputs and a clear finish, and the developer needs a model and a price for the proposal.

Claude Sonnet 5.6 is the fit. Anthropic released it on December 21, 2026 for well-scoped coding, agent, and enterprise workloads, and this nightly job is a well-scoped agent workload. The model ID to send is:

```text
claude-sonnet-5-6
```

At launch, input cost $2 USD per MTok (million tokens) and output cost $10 USD per MTok. If a month of runs uses 30 MTok of input and 3 MTok of output, the proposal can list $60 for input and $30 for output at those rates.